Removing provider access for a departing Claude Code developer in an Enterprise Admin Console organization includes a step that depends on their sign-in:

* Gateway or Amazon Bedrock proxy through an identity provider, or in-app Workforce Identity: revoke their sessions at the identity provider.
* In-app Google: remove their Google account's access to the project.
* In-app Entra ID: revoke their sessions in Microsoft Entra ID.

With a gateway, an Amazon Bedrock proxy, or in-app Workforce Identity or Entra ID sign-in, Claude Code can keep using a token it already holds until the token expires.